**Q: What does the Claude for Government service record about the Claude Desktop installs that our members run? Does it collect our device setting values?**

In release 2026.12.09.1, the Claude for Government service began recording three things for each member: the Claude Desktop version, the operating system, and the installer type that the member runs. It also began counting these by organization. For device settings, that release drew a line between names and values: the service began counting the names of any device settings that the app reports, but not their values.